A developer is building a support agent for a bike rental company. A customer asks for a refund, the agent looks up the booking, and the record shows that the ride was already credited last week. The developer wants the agent to notice this and change course, and not march on through the refund steps it laid out at the beginning.

On Claude Platform, interleaved thinking covers this need. It is thinking that happens between tool calls: once a tool returns, Claude can reason about the result before it makes another call or gives its answer. An agent can therefore revise its plan around what it discovers, and is not tied to the plan it began with. In the Messages API, interleaved thinking comes with adaptive thinking and is on by default.